When should a bot turn on its sound? Tomás, who is prototyping a tool that listens to online language lessons, asks this after his bot joins but receives nothing. In the Zoom plugin's Linux Video SDK session-join example, found in the anthropics/knowledge-work-plugins repository, audio starts inside `onSessionJoin()`, the callback that runs once the session is joined. The code gets an `IZoomVideoSDKAudioHelper*` from the SDK object `video_sdk_obj` and calls `startAudio()`.

```cpp
IZoomVideoSDKAudioHelper* audio = video_sdk_obj->getAudioHelper();
if (audio) {
    ZoomVideoSDKErrors err = audio->startAudio();
    if (err == ZoomVideoSDKErrors_Success) {
        printf("  Audio started\n");
        
        // Subscribe to raw audio (optional)
        audio->subscribe();
    } else {
        printf("  Failed to start audio: %d\n", err);
    }
}
```

The `subscribe()` call, which subscribes to raw audio, is optional and runs only when `startAudio()` returns `ZoomVideoSDKErrors_Success`. Any other result prints the error code, which gives Tomás a number to investigate.